**Design note: planning forward proxy work for an MCP tunnel rollout**

*Scope.* This note covers a new MCP tunnel install for Claude Enterprise, where the tunnel stack reaches Anthropic through the network's HTTP forward proxy.

*Sequencing.* Forward proxy setup is scheduled ahead of the Helm or Docker Compose setup. Three network items are required for any install: the address of a forward proxy that permits the stack's connections to Anthropic, a route for the remaining outbound traffic (image pulls, for example), and, where the organization has an IP allowlist, an entry for the proxy's egress address.

*Effort depends on TLS interception.* Without interception, the job is short: we set the address, configure the forward proxy, and continue the deployment. If we build images for an intercepting proxy, we need a container registry, Docker, cosign at version 3 or later, a decision on the certificate option, and the proxy's root certificate authority (CA) certificate from the network team.

*Credentials.* Should the proxy demand credentials, we ask for a rule that admits the stack without them, which is the preferred arrangement. On Helm, credentials never go in the `HTTPS_PROXY` address, as that address ends up stored in the Helm history and the pod spec.

*Configuration on Docker Compose.* Once `docker-compose.yaml` is written, this line goes under `environment`:

```yaml
HTTPS_PROXY: http://proxy.example.corp:3128
```

| Service | Action |
| --- | --- |
| `tunnel-client` | Add the line to the `environment` key it already has. |
| `setup` | Create an `environment` key and add the line. Skip the service if it was deleted to use our own server certificate. |